The Message Batches API gives a 50% discount on Claude jobs that can wait up to 24 hours. The Claude Cookbook knowledge graph guide lists it as a way to cut extraction cost when a pipeline grows from six demo documents to the thousands behind a production graph. The discount comes with a condition: the job must tolerate that wait for its results.